Every reply from a museum's audio-guide chatbot should sound like the same patient curator, whatever the visitor asks. The developer, working in Ruby, needs one place for those standing directions that is separate from the visitor's question.

On the Claude API that place is the system prompt. The Anthropic Ruby SDK spells its keyword `system_:`, with a trailing underscore, so that it does not shadow Ruby's `Kernel#system`. The value is an array of text blocks. Each block can be written as a plain hash, because the SDK's `OrHash` type alias accepts hashes.

```ruby
require "anthropic"

client = Anthropic::Client.new

message = client.messages.create(
  model: :"claude-opus-5-6",
  max_tokens: 16000,
  system_: [
    { type: "text", text: "You are a patient museum curator. Keep answers short." }
  ],
  messages: [{ role: "user", content: "Who painted the ceiling in this room?" }]
)
```